"Configuration" has a narrow meaning in the measured search, the staged comparison of latency changes to a Claude API workload on an eval. It refers to one combination of three settings: a model, an effort level and a thinking setting. Configurations come from the third stage, where the search measures caching first and then sweeps model x effort x thinking together. Changing any one of the three settings produces a different configuration.